Instant compaction, as shown in the Claude Cookbook's Python recipe "Session memory compaction", removes the wait that compaction normally causes. Compaction replaces a long conversation history with a summary called the session memory. Under the instant pattern, that summary already exists when the user triggers a compaction or a hard limit is reached, so the application swaps it in. Traditional compaction keeps the user waiting while Claude writes the summary, which took over 40 seconds in the recipe's example with `claude-sonnet-4-6`. Prefer the instant pattern when that pause would interrupt the user.